**Moving `send` / `stream` session code to `query()`**

TypeScript code that opened a Claude Agent SDK session and then exchanged messages through `send` and `stream` needs rewriting for SDK version 0.3.142 and later. Multi-turn work goes through `query()` instead, with `continue: true` for the latest session in the directory, `resume` for a specific session ID, or a fork to branch off a copy of the history. The old pattern came from `createSession()` in the experimental V2 session API, which TypeScript Agent SDK 0.3.142 removed.